**Why does a $0-limit user show as blocked but add no lost days?**

*Odd one in our Claude Enterprise usage page: a contractor with a $0 extra-usage limit appears under "Blocked right now," yet "Member-days lost this month" hasn't moved. Bug?*

That's expected. Setting a user's extra-usage spend limit to $0 turns extra usage off for that person entirely. Such a user can be included in the "Blocked right now" count in the "Blocked by a spend limit" view of Organization settings > Usage, but their time isn't treated as time lost to a spend limit.

The member-days figure and the time-at-limit chart include only members who meet two conditions: their limit is above $0, and they reached it. Your contractor fails the first condition.